`sandbox.filesystem.ask` (Claude Code v2.1.354 or later) gates paths for sandboxed commands, but some access goes through without approval. Cases that aren't blocked include Claude's file tools, commands outside the sandbox, and reads allowed by an applied `allowRead` entry at or inside the path. On Linux and WSL2, the session's starting folder or an added working directory stays readable if it is at or inside the listed path.